An end customer's user profile lives in the platform's Anthropic organization, and there is one for each customer that the platform serves under Enterprise Frontier Safeguards (EFS, beta) on Claude models on Google Cloud (Google managed). The platform, a company serving Claude to its own customers, sends the profile's ID with every request made on that customer's behalf. All customers' requests pass through the platform's Google Cloud project, and the separate profiles allow an issue with one of them to be isolated from the rest.